What regulations demand and what legacy systems can deliver are moving further apart, according to Anthropic. The reason given is that compliance requirements keep changing while the older systems stay static, so the gap widens continually. Anthropic counts this among the effects it groups under rising technical debt and security risks, one of three trends that its Code Modernization Playbook says block digital transformation.